**Bash commands that `acceptEdits` auto-approves**

Claude Code's `acceptEdits` permission mode covers more than file edits. In sessions on your computer, it also auto-approves seven common filesystem Bash commands: `mkdir`, `touch`, `rm`, `rmdir`, `mv`, `cp`, and `sed`. The approval is limited in the same way as for edits, to paths inside your working directory or `additionalDirectories`. Even within that scope, a write to a protected path can still prompt, and so can an `rm` or `rmdir` command that Claude Code recognizes as a critical-path removal.